Short-lived key caching explains why two numbers may not match for an organization that uses customer-managed encryption keys (CMEK) with Claude. The number of decryption entries in its cloud key management service (KMS) audit log, whether CloudTrail, Cloud Audit Logs, or Azure Monitor, can differ from the number of human reads, because a read may have no distinct decryption entry. That log still confirms key usage patterns independently. For an account of individual views by Anthropic personnel, use the Access Transparency feed.